**Checking whether Claude remembers members' past chats**

Whether Claude carries over context from a member's own earlier chats depends on the admin switch "Enable memory for your team". That switch covers memory only and does not apply to searching past chats. For the state in force after all policies are applied, call `GET /v1/compliance/organizations/{organization_id}/settings` in the Claude Compliance API and find the true-or-false entry named `memory_enabled` in the `settings` array.